# Troubleshooting: a `claude -p` run with a Claude Code mod never exits

**Symptom.** A `claude -p` run that loads your mod keeps starting turns until you stop it yourself.

**Cause.** The mod, which is plugin code that calls Claude Code's mods API from hooks, submits a prompt with `$.prompt.submit` at the end of every turn. Each prompt starts another turn, and without `--max-turns` or `--max-budget-usd` nothing ends the loop.

**Fix.** Add either flag to the command in your shell:

```bash
claude -p "find the TODOs" --max-turns 5
```

At the limit, the mod's next prompt is refused instead of starting a turn, and the run ends. If other people start the run, change the mod so that it stops submitting prompts once its work is done.

**The run still passes its limit.** Run `claude --version` and update Claude Code if the version is earlier than v2.1.304. A mod's prompts are refused at the limit from v2.1.299, and the turns of subagents that a mod spawns count toward `--max-turns` from v2.1.304.

**The run now ends too early.** Read the reason on the refused call.

- `the run reached its --max-turns limit`: turns from the mod's prompts and from its subagents used up the allowance. Start the run with a higher limit, or have the mod stop making the call. The count resets, and calls are accepted again, if the run takes another prompt from the user or the SDK application.
- `the run is past its --max-budget-usd limit`: start the run with a higher `--max-budget-usd` (in the Agent SDK, raise the spend limit), or have the mod stop making the call. This limit measures the run's total cost so far, which keeps growing across new prompts, so a retry returns the same reason.